Some complexity is beyond what a system built around a single agent can address, and handling it calls for several agents working in coordination. For that reason, mastering multi-agent coordination leads a numbered list of four areas that organizations are urged to attend to immediately as they plan for 2026. The list and its ordering come from Anthropic's 2026 Agentic Coding Trends Report.